**The `federated-ci` example (Anthropic Terraform provider)**

`federated-ci` is one of the Organization examples in anthropics/terraform-provider-anthropic, stored at `examples/organization/federated-ci/`. Applying it with the Anthropic Terraform provider creates two things: a workspace, and a service account that GitHub Actions workflows can act as. The credential it requires is an `org:admin` profile. Like the other examples in the repository, it is a complete configuration that can be copied and run.